Anthropic's "Building Effective AI Agents" guide states that multi-agent systems use roughly 10-15x more tokens than single agents. For teams with a limited budget or limited tokens, it therefore recommends single agents or carefully designed parallel workflows. It also advises doing the math on expected volume before committing to a complex architecture.